**Long reviews clutter our PR threads. How does the Claude Cookbooks review-pr command deal with that?**

It collapses the long parts. When posting to GitHub, the `review-pr` slash command in anthropics/claude-cookbooks tells Claude to wrap the Detailed Review section in a collapsible `<details>` tag to reduce noise. Its posting template gives the Actionable Feedback list the same treatment, while the Recommendation and Summary sit outside any `<details>` block and remain visible. After those two visible parts, the template continues:

```markdown
<details>
<summary>Actionable Feedback (N items)</summary>

- [ ] items...

</details>

<details>
<summary>Detailed Review</summary>

[full review content]

</details>
```